Your own server certificate stands apart from the other two certificate options for MCP tunnels in Claude Enterprise. A setup token and "your own CA" (certificate authority) both leave the server certificate for the tunnel stack's proxy to the stack's setup component. This option alone makes you the issuer, and whoever issues the certificate this way also checks it and renews it.